An email marketer has a Monday meeting coming up. She needs to see which campaigns exist, look at the numbers for a campaign, and get a view of email as a whole. She is checking whether a Claude plugin for Insider One covers that ground.

The Insider One plugin in the Claude marketplace, which queries Insider One CDP and APIs using natural language, lists exactly three tools:

- `list_email_campaigns`
- `get_email_campaign_analytics`
- `get_email_overall_analytics`

All three names refer to email. Going by the names, the first lines up with her need for a list of campaigns, the second with campaign analytics, and the third with overall email analytics. The listing describes the plugin's access, through Insider MCP, as controlled and read-only, so these tools are for retrieving information for her meeting and not for editing campaigns.